# Why yesterday's backup file can vanish

A podcast-editing startup wraps its database backup in a script that writes to the same output file on every run. That habit is dangerous for the backup taken before upgrading self-hosted Claude Managed Agents. The dump is encrypted with the `age` tool, and `age` overwrites existing files, so a run that reuses a name replaces whatever backup was there.

The backup must therefore go to a file name that isn't in use. The documented pattern carries the number of the release being left behind:

```
cma_server-<old-version>.dump.age
```

`<old-version>` is the old release's number, which appears in the name of the archive that the deployment was installed from. A startup leaving 0.15.0 passes `-o cma_server-0.15.0.dump.age` to `age`. If a file with that name already exists in the directory, the developer needs an unused name before running the command.